**Briefing: the Dice listing in the Claude Marketplace**

*What it is.* Dice is a Claude Marketplace listing for finding active tech jobs on Dice. Its page is claude.com/marketplace/plugins/dice. The integration gives a person working in Claude access to Dice's job database, and the means of access is conversational AI search, in which the person describes the job they want in a chat.

*What Dice claims about its background.* The listing credits Dice with "30+ years of tech-only specialization". It ties that history to its description of the database, which it says offers "unparalleled breadth and depth". Both phrases are the listing's own characterization of Dice.

*What the coverage is said to include.* Two dimensions are named. By field, the listing says Dice covers every tech discipline, and it gives AI/ML (artificial intelligence and machine learning) and cybersecurity as the examples that mark out the range. By employer, it says the jobs come from companies of all sizes.

*What it adds to Claude.* The Tools part of the listing, which names the functions the integration supplies, has a single entry:

- `search_jobs`

No other tool appears there, which matches the one purpose stated in the listing's tagline, "Find active tech jobs on Dice".

*Scope.* The jobs are described as active, and they are tech jobs, in keeping with the tech-only specialization that the listing attributes to Dice.